**No sorting or renaming before audit prep begins**

A person with a pile of audit files might expect to clean up the names and separate policies from procedures, contracts, evidence, and scans before asking an AI tool for help. That preparation is unnecessary when each file is identified by reading it. The Claude desktop app works this way in a Claude Cowork task: Claude takes the whole folder in one go and determines what every document is from the file itself.